`allowedMcpServers` and `deniedMcpServers` are Claude Code's two filters for MCP servers: the first is the allowlist of permitted servers, the second the denylist of blocked ones. Either key may appear in any settings scope. For an organization to enforce them, though, they should arrive through a managed settings source, which means server-managed settings, `managed-settings.json`, an MDM profile, or the registry.